The Papermark plugin manages share links from Claude with the tools `create_link`, `get_link` and `delete_link`. Papermark's Claude marketplace listing says users can generate secure share links in natural language, with expiration dates, NDAs and dynamic watermarks. The plugin as a whole is for managing Papermark data rooms and tracked documents from Claude.